Going through every dream in a workspace, archived ones included, takes more than the default request. By default, Claude Managed Agents returns these research-preview memory curation jobs with the newest first, 20 at a time, leaving archived dreams out. Raising `limit` allows up to 100, the `page` cursor reaches further results, and setting `include_archived` to `true` adds the archived ones (`Limit`, `Page` and `IncludeArchived` in C# and Go). The Python SDK call is `client.beta.dreams.list`:

```python
for listed_dream in client.beta.dreams.list(limit=100, include_archived=True):
    print(listed_dream.id, listed_dream.status)
```